A copy chief worries that if her team drafts ads with AI, first drafts will go out unedited and the writers' judgment will disappear from the work.

Austin Lau, a growth marketer at Anthropic, described where people stay involved in his Claude Code ad workflow. "Claude is a great brainstorming partner, but sometimes it doesn't get it right on the first try," he said in Anthropic's January 2026 article. Much of his work, he explained, is riffing and going back and forth to refine the copy over time. He evaluates each headline by asking whether the value proposition lands, whether the tone is right and whether it stands out from competitors. Human input also comes earlier. "All of the copy and examples that we provide Claude were written in partnership with the product marketing and copywriting teams," Lau said.